Bigger pages is a latency lever for Claude API agents whose tools return results one page at a time. It means raising the amount each lookup returns, for example doubling the estimate lines or ledger rows per call. A task that pages through long results then needs fewer lookups, and so fewer model calls. The lever adds input tokens in exchange. It is recommended where tasks page through long results, since those are the tasks that have lookups to eliminate.